A cloud thread is a unit of work in a Claude project that is backed by a Claude Code cloud session. A project is one ongoing conversation in which Claude starts a thread for each task, and every thread is a cloud session unless you let Claude run it on your computer. Because of that backing, the GitHub access options and the auto-fix on pull requests that come with Claude Code in the cloud are part of how cloud threads work. Projects are in public beta on Pro, Max, Ultra, Team, and Enterprise plans.